**Limiting Allow for all tasks to read-only tools**

*In Claude Desktop on 3P I'd like people to keep permanent approvals for plugin tools that only read, but not for the others. Is there a switch, and does it cover scheduled runs?*

Set `mcpWriteToolsAlwaysAllowEnabled` to `false`. For any tool that a plugin's MCP server doesn't mark as read-only, the approval prompt no longer offers **Allow for all tasks**, and Claude doesn't use approvals that users saved earlier.

Scheduled runs are the exception: they still use those saved approvals. To stop that, set `mcpScheduledTaskApprovalLifetimeDays` to any value, which keeps scheduled runs from using these approvals.